**From status codes and exit codes to a definition**

An HTTP status code, a header, an OAuth redirect or a change in connection lifecycle is visible at the transport level of the Model Context Protocol (MCP). With a local transport, stdio stream content and exit codes are visible at the process level. The messages on the wire can be inspected directly. SEP-2484, created on 2026-03-27, groups everything a conformant peer can detect through these channels under the term observable protocol behavior, which determines whether a Standards Track proposal needs a conformance scenario.